**Does Claude need this text character for character?**

That question decides how third-party text is prepared for a result. Source code that Claude edits has to arrive exact, so it's left alone. Other outside text, like a fetched page or an email, has each `<` changed to `&lt;` and each `>` changed to `&gt;` first. The substitution makes prompt injection less likely but can't rule it out. Escaping angle brackets is among the practices for handling tool output with async tools on the Claude Messages API.